A nonprofit's legal lead answered every setup question from memory because nothing was written down. He would like something to hand to his HR colleagues.

The cold-start-interview skill in the employment-legal plugin, from Anthropic's claude-for-legal repository, tells Claude to offer standalone write-ups in two cases.

If no jurisdiction list was uploaded, Claude is to offer at the end of Part 1 a standalone jurisdiction table that he can maintain and share. It holds the same state and country data just captured, in a format that is easier to edit as the organization grows.

If no termination checklist or severance template was uploaded, Claude is to offer at the end of Part 2 a termination-review checklist and a high-risk-flag memo. They carry the content just captured, formatted so that HR partners "can read it without a legal decoder." Both are offers that he can accept or decline.